**Q: If our company qualifies for EFS ZDR but one of our customers doesn't, is that customer locked out of Claude's top models?**

No, but that customer won't get Enterprise Frontier Safeguards zero data retention (EFS ZDR) yet. Offering EFS ZDR requires both your company and your customers to be eligible. In the meantime, customers who don't qualify can use Claude's most capable models in your product under the default data retention policy. If you or your customers aren't eligible yet, you can register interest or talk to your account team. Anthropic said in its December 17, 2026 announcement that companies eligible to offer EFS ZDR will be notified with instructions on how to get started.